**Showing a useful failure message**

Mateo maintains an internal portal for a school district. One button starts an agent deployment, and when something goes wrong the page only says "Something failed." The help desk staff want more to go on than that.

The portal calls Run Deployment Now, the Claude API's beta endpoint at `POST /v1/deployments/{deployment_id}/run`. It returns a `BetaManagedAgentsDeploymentRun` object, which records whether session creation succeeded or failed. In Anthropic's example 200 response, that object has an `error` field holding an object with a `message` and a `type`:

```json
"error": {
  "message": "message",
  "type": "environment_archived_error"
}
```

`"environment_archived_error"` is the example value of `type`. Mateo can read `error` from the response body, display `error.message` to staff and log `error.type`. The record does not track the session's lifecycle after creation.